Before a university's student-records migration begins, a tech lead named Helen asks which automated specialists will work on the code, and whether those that produce new code can wander into other teams' folders.

Her team uses Anthropic's Code Modernization plugin for Claude Code, which has eight agents:

- `legacy-analyst`
- `business-rules-extractor`
- `architecture-critic`
- `security-auditor`
- `test-engineer`
- `version-delta-analyst`
- `uplift-migrator`
- `scaffolder`

The plugin's commands invoke these agents, so Helen's engineers can follow the normal command path without calling them by hand. The agents can also be invoked directly.

On her second question, the plugin's README states a boundary for the last two in the list: `uplift-migrator` and `scaffolder` write only inside their own unit's directory.